# Why an MCP App's CDN import is blocked, and the fix

Scripts from other origins don't run by default in the sandboxed frame that displays an MCP App (an MCP server's interactive UI in a Claude conversation); only inline scripts and those from the frame's own origin do. A UI that imports the MCP Apps SDK's `App` client from unpkg.com therefore fails until the server allows that origin. A production server should host the script itself or bundle it into the HTML, naming just its own origin. The JavaScript setting for this is `_meta.ui.csp.resourceDomains` on the entry that `registerAppResource` returns, shown with `DICE_UI` as the `ui://` URI and `DICE_HTML` as the markup.

```js
contents: [{
  uri: DICE_UI,
  mimeType: RESOURCE_MIME_TYPE,
  text: DICE_HTML,
  _meta: { ui: { csp: { resourceDomains: ['https://unpkg.com'] } } }, // let the sandbox load the App script
}],
```